Capturing what a tool returned in Claude Code's beta OpenTelemetry traces means enabling the `tool.output` span event, which attaches to `claude_code.tool`. One variable, `OTEL_LOG_TOOL_CONTENT=1`, is enough for Read and Bash, and from v2.1.283 for MCP tools, WebFetch and WebSearch. Edit and Write need a second variable alongside it, `OTEL_LOG_TOOL_DETAILS=1`. Check the wider effect before turning that one on, because it applies beyond those two tools and puts tool arguments into other parts of the telemetry.